**Q: I moved from an API key to a token months ago and assumed the token overrides whatever else is in my shell. Now a Claude API script gets 401 although the token works elsewhere. What did I get wrong?**

The precedence runs the other way. When `ANTHROPIC_API_KEY` and `ANTHROPIC_AUTH_TOKEN` are both set, the API key wins over the token, and some older SDK major versions send both headers. If your shell still exports the old key and that key has gone stale, the call fails with 401 `authentication_error` no matter how valid the token is.

Keep only the variable you mean to use. In your case, that means removing the key:

```bash
unset ANTHROPIC_API_KEY
```

Someone who intends to authenticate with the key would unset `ANTHROPIC_AUTH_TOKEN` instead.